**Q: We run several workspaces in ClickFunnels, and I only want Claude in one of them. If I connect it, does it get the whole account, or can I fence it in?**

You can limit it. When you connect the ClickFunnels connector to Claude, you choose exactly which workspaces Claude can access, so you could authorize one and leave the others out. You also grant read/write permissions per category, which sets what Claude may read or write in each. According to the connector's listing in the Claude marketplace, access is scoped to those grants on every request, and "Claude can never reach workspaces you didn't authorize."